**Q: I'm drafting my first protocol with the clinical-trial-protocol skill from Anthropic's anthropics/healthcare repo. Does its template say anything about how to name the study? My working title is about forty words long.**

It does. The bundled template, `assets/FDA-Clinical-Protocol-Template.md`, says a protocol title should be easy to remember, recognizable by administrative support staff, and sufficiently different from other protocol titles to avoid confusion. It states the aim in one sentence: "Brevity with specificity and neutrality is the goal." A forty-word title would work against that aim.

The template also allows a "short title," such as an abbreviation used to refer to the study. You include it on the title page, and it can then be used throughout the document in place of the full title.